**Which shell runs my Claude Code status line command on Windows?**

A status line command can be interpreted by different shells on two Windows computers, because Claude Code picks the shell based on what is installed. If Git Bash is absent, the command goes through PowerShell. If Git Bash is present, Claude Code routes the command through Git Bash instead. The command in question is the `command` value of the `statusLine` setting, whose printed output appears in the bar at the bottom of the Claude Code interface.